**Caching a prompt without placing breakpoints yourself**

A developer who wants repeated prompt content cached on the Claude API, and who doesn't want to mark individual blocks, can add one field at the top level of the request. To confirm that a second call benefited, check the response's `usage.cache_read_input_tokens`, which reports tokens read from the cache. This setup is called automatic prompt caching, and the field is `"cache_control": {"type": "ephemeral"}`. A Python request built this way looks like:

```python
request = {
    "model": model,
    "max_tokens": max_tokens,
    "system": system,
    "messages": history,
    "cache_control": {"type": "ephemeral"},
}
```